**`profileInclude`, `include` and `--include` in Anthropic Sandbox Runtime**

These options add a directory to srt's Windows (alpha) profile read grant for every session: `profileInclude` goes to the install, `include: [...]` to `grantWindowsProfileRead()`, and the repeatable `--include` to the CLI, with a path that is absolute or relative to the profile.

```typescript
await installWindowsSandboxAsync({ srtWin, profileInclude: ['tools\\cargo'] })
```

```
srt-win profile grant --include <path>
```

Additions are recorded as `extraInclusions` in the grant's status and stay on later runs that do not name them. `replaceInclusions: true` (`--replace-includes`) makes the given list the whole added list. Nothing removes a built-in entry.